**Memory stores: do they follow a switch?**

Memory stores in Claude Managed Agents (beta) normally carry over from a cloud environment to a self-hosted sandbox. Anthropic mounts them at `/mnt/memory/` in a cloud environment. In a self-hosted sandbox, the worker (the program you run to execute tool calls) downloads them to the same path and syncs them. Two platforms are exceptions: Claude Platform on AWS and Claude Models on Google Cloud (Anthropic managed). There, only cloud environment sessions can use memory stores, so they don't carry over.